A market-research agent built on the Claude API runs a dozen tool calls to compare competitor prices before it writes its report. Analysts watching the panel see nothing change for long stretches, and some reload the page, assuming it crashed.

For an agent interface, the `display` field on Claude's thinking configuration can stream the short progress notes that the model writes between tool calls. The analysts would then see brief updates as the work moves along. Only some models write these notes, and the field's values and defaults differ by model, so the developer has to check the model the agent runs on. Where notes are unavailable, the application can show its own status line naming the current tool. The developer times how soon analysts first see anything, keeps time to first text and time to finish alongside, and runs the eval.